**New to this. My company blocks some labels so that Claude can't read certain emails. Does the same thing happen with meetings on my calendar?**

It does not. Those labels are Microsoft Purview sensitivity labels, and an organization on an Enterprise plan can choose some that Claude will not work with for members signed in with an account in its Claude organization. In Claude for Outlook, the check applies to received email and drafts, where a blocked label brings up "Claude is unavailable for this email". Calendar items are outside the feature: meetings and events are not checked for blocked labels, so label blocking does not keep Claude away from them.